**A service turned off sampling and vanished from our Claude cost chart**

*One of our internal services started sending its own `traceparent` header, and its Claude API spend disappeared from the chart we build on OpenTelemetry spans. Is that possible, or is our pipeline broken?*

It's possible. Any caller can drop a request's spans by switching off the sampled flag in the `traceparent` header it sends, so that traffic never reaches a span-based chart. Span delivery is best effort as well, which means gaps can appear even when sampling stays on. For both reasons, spans shouldn't be treated as a complete record of Claude API usage. Use the Usage and Cost Analytics API for that: it also counts requests that have no spans, typically within 4 hours.